**Removing a plugin from one place while using it in another**

Sofia consults for two clients and has the same Claude Code plugin installed in both projects. One contract has ended. She plans to copy the plugin's folder somewhere safe before removing it, afraid that the other project will lose its configuration.

For this removal, `claude plugin uninstall` already keeps what she cares about. When the plugin is still installed at another scope or in another project, Claude Code keeps its stored options and secrets and its data directory, `~/.claude/plugins/data/<id>/`.

The `--json` result can mislead her here:

```bash
claude plugin uninstall formatter@my-marketplace --scope project --json
```

It shows `keptData: false` in two situations: when Claude Code deletes the directory, and when another installation is the only reason the directory remains. A `false` value alone doesn't tell Sofia that anything was deleted.